**Moving our ZDR eligibility job from my laptop to an automated workload. Which credential and scope?**

Use a Workload Identity Federation token with the `workspace:developer` scope. That is the credential for a workload that runs the check of which end customers (your platform's own customers) are eligible for zero data retention (ZDR) on Claude Platform. CLI sign-in is the method for running the check on your own machine, so it fits your laptop but isn't the one to carry over to the workload.

One requirement is the same in both places: the credential needs the developer role or higher. Verify the role when you set up the workload's identity.